**I listed fields under `required` in my Claude tool's `input_schema` and thought that guaranteed them. Is there a switch that enforces the schema?**

There is: strict tool use. Without it, your code can still receive invalid calls, such as one missing a required parameter. Adding `"strict": true` to the Claude API tool definition makes each completed call match the tool's `input_schema`:

```json
{
  "name": "get_weather",
  "description": "Get the current weather in a given location",
  "strict": true,
  "input_schema": {
    "type": "object",
    "properties": { "location": { "type": "string" } },
    "required": ["location"],
    "additionalProperties": false
  }
}
```

The guarantee covers completed calls. A response cut off at the `max_tokens` limit during tool use still needs a retry with a higher `max_tokens`.